A PDF report, a spreadsheet or the highlighted source document: these are the three things a reviewer can export after working through a commercial real estate review in one Claude marketplace connector. Before exporting, the reviewer goes item by item and either approves or flags each one. The connector with this approve, flag and export sequence is CREparser Deal Review.